An IT lead at a logistics firm needs meetings inside the company's Mac desktop tool soon. He also wants hosts to follow company rules, and he wants the help desk to have data when someone reports a bad call. The closest match is Scenario 1, "Enterprise desktop collaboration app," in the macOS Meeting SDK scenarios of the Zoom plugin, a partner-built Claude plugin in the anthropics/knowledge-work-plugins GitHub repository.

Three choices define that scenario. The app embeds the default UI, the ready-made meeting interface, because the goal is fast rollout. It adds policy-based host controls, which answers his wish for hosts to work within company rules. It also logs meeting lifecycle and quality stats, and the stated purpose of that logging is support analytics, which is what his help desk would draw on.